# Briefing: What Interface Copy Is For, According to the frontend-design Skill

**Subject.** The frontend-design skill, published by Anthropic in the claude-plugins-official repository, gives Claude guidance on visual design for new or reshaped user interfaces. Part of that guidance covers copy, meaning the words that appear in the interface.

**Position.** The skill holds that words appear in a design for one reason: "to make it easier to understand and use." It classes them as design content and not as decoration. Copywriting is owed the same intentionality and minimalism that a designer would bring to spacing and color.

**First step.** Two questions come before any writing. Claude is told to ask what the design needs to say, and how that can best be said to help the person navigate the experience.

**Point of view.** Copy is written from the end user's perspective. Things are named in simple language by what users will understand, and not by how the system is built. The skill's own example is that a user manages notifications, not webhook config. The first term describes what the person handles, and the second describes the implementation.

**Register.** Text should describe what something is or does in plain terms rather than sell it. When a clever phrase competes with a clear one, the skill leaves no exception: being specific and legible to new users is "always better than being clever."

**Why it matters to the skill.** A design brief often contains no real content, which leaves Claude to supply copy and placeholder text, and the skill warns that copy can make a design feel as templated as the visuals can.